**Q: I'm new to this. When I hook an MCP server up to Claude, does it only add tools, or can it bring anything else along?**

A connected MCP server can supply more than tools. With the Claude feature called Skills over MCP, the server can also give Claude skills, which the Claude changelog describes as "the instructions for doing a task well." The skills arrive alongside the server's tools, so connecting one server can provide both. The changelog announced this feature as out of beta and generally available. Whether it is active for you depends on your plan: it is on by default for Pro, Max, and Ultra, and it was off by default for Team and Enterprise when general availability was announced.